Hannah, a mobile developer at a logistics firm, likes a lean setup and is switching off Claude Code plugins that she rarely uses. Most of them turn off without complaint. One does not, and Claude Code answers with this line, where `<name>` is the plugin's name:

```
Plugin "<name>@synced" is required by your organization and can't be disabled here
```

She has not mistyped anything, and a second attempt will give the same result. The `@synced` suffix shows that this is a synced plugin, and the rest of the message says that her organization requires it. In Claude Code, a synced plugin that the organization requires cannot be disabled from there.

Hannah therefore leaves that plugin enabled and carries on trimming the plugins that her organization does not require.